**How to summarize file operations from a code execution response (Claude API, Python SDK)**

Claude's code execution tool reports each action as a pair of blocks. A `server_tool_use` block, with an `id` such as `srvtoolu_01C4D5E6F7G8H9I0J1K2L3M4`, holds the call. A result block follows it and echoes that value in `tool_use_id`. Shell commands answer with `bash_code_execution_tool_result`, while file operations answer with `text_editor_code_execution_tool_result`. The function below handles the second kind, given a `response` from `client.messages.create`:

```python
def summarize(response):
    for block in response.content:
        if block.type != "text_editor_code_execution_tool_result":
            continue
        r = block.content
        if r.type == "text_editor_code_execution_view_result":
            print(block.tool_use_id, "viewed", r.num_lines, "of", r.total_lines)
        elif r.type == "text_editor_code_execution_create_result":
            print(block.tool_use_id, "already existed:", r.is_file_update)
        elif r.type == "text_editor_code_execution_str_replace_result":
            print(block.tool_use_id, "diff:", r.lines)
```

Each branch matches one command of the `text_editor_code_execution` sub-tool:

- **`view`** takes a `path`. Its result has `file_type` (such as `"text"`), `content`, `num_lines`, `start_line` and `total_lines`.
- **`create`** takes a `path` and `file_text`. Its result has `is_file_update`, which is `false` for a file that didn't exist before.
- **`str_replace`** takes `path`, `old_str` and `new_str`. Its result has `old_start`, `old_lines`, `new_start`, `new_lines` and a diff in `lines`.

To print the file name, find the call whose `id` equals `tool_use_id` and read `path` from its `input`. One case needs care: when Claude calls one of your client tools alongside code execution, the code execution call comes back without its result, which arrives in a later response after you send your `tool_result` blocks.